**`CLAUDE_CODE_USE_POWERSHELL_TOOL` on Linux, macOS, and WSL**

`CLAUDE_CODE_USE_POWERSHELL_TOOL` controls Claude Code's PowerShell tool, the tool that runs PowerShell commands. On Linux, macOS, and WSL, setting the variable to `1` enables it. The tool has one prerequisite on those platforms: `pwsh` must be on your `PATH`. A Windows machine without Git Bash needs no such step, because Claude Code enables the tool there automatically. Windows with Git Bash follows separate rules that depend on the account or provider.

```bash
export CLAUDE_CODE_USE_POWERSHELL_TOOL="1"
claude
```